A weekly control runs an expected 52 times, and testing it for SOX purposes calls for 5 items at low risk, 8 at moderate risk and 15 at high risk. For a monthly control, with 12 occurrences, the matching figures are 2, 3 and 4, and for a quarterly control, with 4 occurrences, they are 2, 2 and 3. An annual control has a population of 1 and a sample of 1 at every risk level. These numbers come from the sample size table in the audit-support skill of Anthropic's finance plugin.